Telling Claude to act as a coding assistant that always gives Python examples is the job of a system prompt. In TypeScript, the Claude API accepts that prompt in two shapes: one string, or an array of text blocks like `[{ type: "text", text: STABLE_SYSTEM, cache_control: { type: "ephemeral" } }]`. Either shape is the value of the top-level `system` field passed to `client.messages.create`.

```typescript
const response = await client.messages.create({
  model: "claude-opus-5-6",
  max_tokens: 16000,
  system: "You are a helpful coding assistant. Always provide examples in Python.",
  messages: [{ role: "user", content: "How do I sort a list?" }],
});
```